Before inserting an operator instruction into a Claude API conversation history, check the entry that would sit just ahead of it. A user message there is fine. An `assistant` message is fine only if it ends in server-tool use. Having nothing ahead of it is not allowed, because the instruction cannot occupy index 0 of the list. These limits apply to the mid-conversation system message, the `{"role": "system", ...}` entry in `messages`, which is available only on models that support it; the rest return HTTP 400.